**I'm scripting a search for the rule behind `credential_host_restricted` on a Claude Tag credential. What would a naive script miss?**

The "network rule" in the message is a Bundle's domain entry. With the Claude Tag API (beta, Claude Enterprise only), a narrow search can miss it in four ways:

1. **Other Bundles:** list them all and read each one's domain entries, because the entry can live in a Bundle that's attached somewhere else.
2. **Partial blocks:** an entry counts even when it blocks only some methods or paths.
3. **Approval rules:** entries that require approval show up as block entries.
4. **Unlisted Bundles:** the API doesn't list Bundles that Claude Tag manages.

If the script finds nothing, look in claude.ai. If the entry isn't there, ask your Anthropic account team.